# How to Set Up OpenTelemetry Tracing for Claude

OpenTelemetry tracing on Claude Platform has two setup paths, SDK tracing and API tracing. Follow one, or follow both to see a request's SDK spans and API spans (the individual steps of a request) in the same trace.

## Path 1: SDK tracing

This path is done in your application code, and no permission is required.

1. Install the Anthropic SDK.
2. Register a tracer provider.

## Path 2: API tracing

This path is configured in the Claude Console or through the Admin API.

1. Confirm your platform. API tracing is supported on the Claude API, Claude Platform on AWS, and Claude Models on Google Cloud (Anthropic managed).
2. Make sure that you have Admin permission, which API tracing requires.
3. Add a destination, either in the Claude Console or with the Admin API.

## Using both paths

Complete both setups. The combination needs Admin permission and is supported on the same three platforms as API tracing alone. In return, it captures everything that either kind of tracing records.

## Letting Claude Code do the setup

Claude Code can set up the feature for you with this prompt:

```text
Set up OpenTelemetry tracing with the Claude API and Anthropic SDK
```

## Viewing the results

Open the traces in your existing observability platform. Spans from the API and the SDK use attributes from the GenAI semantic conventions, so a platform that supports those conventions can recognize them without further configuration.